"Encouraging parallel tool calls with a batch tool" is a March 2025 recipe from Anthropic in the Claude Cookbook, tagged Tools. It presents a batch tool meta-pattern. The purpose of the pattern is to encourage Claude to make parallel tool calls, meaning several tool calls in a single turn. The recipe is listed at platform.claude.com/cookbook.